**Following money from account to account in MongoDB**

Tracing where funds go means treating each transaction as a link: the recipient of one transfer is looked up as the sender of the next. After a `$match` on `sender.account_number` selects the starting account's transactions, this `$graphLookup` stage, in Python and shown with its default collection and depth, walks those links:

```python
{"$graphLookup": {
    "from": "transactions",
    "startWith": "$recipient.account_number",
    "connectFromField": "recipient.account_number",
    "connectToField": "sender.account_number",
    "as": "chain",
    "maxDepth": 4,
    "depthField": "depth",
}}
```

The fraud-review agent on Claude Managed Agents in the Claude Cookbook's MongoDB Atlas recipe gets both stages from `build_graph_pipeline`.